Follow a tool result on its way back to an agent in Claude Managed Agents. It goes first to the short script that made the call, then the script gives output, and the agent reads that output before answering your app. During the minutes in between, your app can send another message and get a reply, since the script is waiting in the agent's place. This routing is how async tools, a beta feature, work.